**Q: I can already paste a long prompt into Claude Code whenever I need it. What do I gain by turning it into a slash command?**

A slash command is a Markdown file holding a prompt that Claude executes when the command is invoked. The command-development skill in Anthropic's plugin-dev plugin names four things that commands provide. The first is reusability: the prompt is defined once and used repeatedly. The second is consistency, because common workflows become standardized. Sharing is the third, since a command can be distributed across a team or across projects. The last is efficiency, meaning quick access to complex prompts. For a long security-review prompt, that means saving it once as `review.md` and invoking it afterward as `/review`.